**Before committing, I want a script that prints how many Claude tokens my working copy of `CLAUDE.md` gained or lost against `HEAD`. How would you build it in Python?**

Pull the committed text out of git with `subprocess`, read the current file from disk, and count both through the Anthropic Python SDK:

```python
from anthropic import Anthropic
import subprocess

client = Anthropic()
def count(text: str) -> int:
    return client.messages.count_tokens(
        model="claude-opus-5-6",
        messages=[{"role": "user", "content": text}],
    ).input_tokens

before = subprocess.check_output(["git", "show", "HEAD:CLAUDE.md"], text=True)
after = open("CLAUDE.md").read()
print(count(after) - count(before))
```

Two calls are needed because the Claude API's `count_tokens` endpoint is stateless. A positive number means the file grew since the last commit. Set `model` to the ID you use for inference, since counts are model-specific.